When picking a Claude model for a request that loads Skills, choose from these families. Opus offers `claude-opus-5-6`, `claude-opus-5-5`, `claude-opus-5`, `claude-opus-4-8`, `claude-opus-4-7`, `claude-opus-4-6`, and `claude-opus-4-5-20251101`. Sonnet offers `claude-sonnet-5-6`, `claude-sonnet-5-5`, `claude-sonnet-5`, and `claude-sonnet-4-6`. Haiku has `claude-haiku-5-5` and `claude-haiku-4-5-20251001`. Fable has `claude-fable-5-2`, `claude-fable-5-1`, and `claude-fable-5`. Mythos has `claude-mythos-5-2`, `claude-mythos-5-1`, `claude-mythos-5`, and `claude-mythos-preview`. Together these 20 models support Agent Skills through the API.